On her laptop, a bakery chain's developer has no identity provider to issue tokens, yet she wants Claude to query the private oven-schedule server from a script. She holds a Developer API key scoped to the whole organization.

That key works for calling a server behind an MCP tunnel on Claude Platform (research preview), with one addition. A Messages API request to a tunneled Model Context Protocol (MCP) server must run in the workspace where the tunnel was created, so an organization-scoped Developer API key needs the `anthropic-workspace-id` header set to that workspace.

Two alternatives also avoid federation. One is a Developer API key scoped to the tunnel's workspace. The other is a CLI sign-in token for that workspace. Teams that use Workload Identity Federation have a fourth option: a token for that workspace with the `workspace:inference` or `workspace:developer` scope.